John Albert, a business development rep at Anthropic, recommends that teams share their Claude skills with one another. Skills here are the repeatable Claude workflows his team built, such as one that drafts inbox replies. According to his August 7, 2026 article, Anthropic's business development team keeps its most-used skills in a shared plugin. A skill is promoted into that plugin once the team establishes that reps use it consistently in their daily work.